Getting a token is not enough for the setup component of a Claude Platform MCP tunnel (research preview) to use the Tunnels API. The federation rule behind the exchange also needs `workspace:manage_tunnels` in its scope, and its service account needs membership in the workspace that holds the tunnel. With either one missing, the OIDC exchange can succeed and the Tunnels API still answers with `403`.